Marta runs a small credit research desk. Her team already uses an add-on that drafts company profiles and earnings previews, but nothing in it covers the covenant reviews that fill her week. She wonders whether the tool is finished or still growing, and whether anyone wants to hear what is missing.

The add-on is the partner-built S&P Global plugin in Anthropic's anthropics/financial-services GitHub repository, which currently offers skills for tearsheets, industry transaction summaries and earnings previews. Its README says the makers are actively building additional skills and plugins across a range of financial workflows, and adds: "We'd love to hear what would be most useful to you!" That statement names no particular future skills and gives no dates, so Marta should not count on a covenant feature. She can describe her need by writing to commercial@kensho.com or by opening an issue in the repository.